Claude has nonprofit pricing, and an organization that wants to know how to access it can learn the steps on Claude Academy. The same guide answers two other early questions: how to connect fundraising and donor management tools, and how to get the team going with Claude. Its title is "Getting started with Claude for nonprofits", and it appears among the starting points of the Claude for nonprofits collection.